**Scenario: two admins, one increase request**

An internal chat bot at a Claude Enterprise organization posts each spend limit increase request (a member's ask for more usage, made in claude.ai) with Approve and Deny buttons. It uses the Spend Limits API through the Python SDK, with an Enterprise Admin API key holding `read:spend_limits` and `write:spend_limits`.

**9:02.** The bot loads the request by ID. This is `GET /v1/organizations/spend_limit_increase_requests/{id}`, which needs only the read scope.

```python
import anthropic

client = anthropic.Anthropic()
requests = client.beta.organization.spend_limits.increase_requests

request = requests.retrieve("slir_01AbCdEfGhIjKlMnOpQrSt")
print(request.id, request.status)
```

The status is `pending`, so the request normally carries a live `spend_summary`. The bot shows the member's effective limit and period-to-date spend from it without querying anything else. Had the summary been `null` because it could not be computed, the bot would have shown "unavailable".

**9:10.** Priya approves at $750.00. The bot messages members itself, so it suppresses the email that Anthropic sends by default.

```python
requests.approve(
    "slir_01AbCdEfGhIjKlMnOpQrSt", amount="75000", suppress_notification=True
)
```

The amount is in cents because the organization is billed in USD.

**9:11.** Marco, looking at a stale message, clicks Deny. The API rejects the call, since an approved request cannot be denied. The bot retrieves the request again, finds `approved`, and tells Marco that the request was already decided the other way.

**Had Priya denied it instead,** Marco's click would have succeeded quietly: denying an already-denied request returns 200 along with the existing resource. The two outcomes let automation tell a repeated decision from a conflicting one.